**Q: Before I create storage for our EFS platform on Google Cloud, which APIs need turning on? I figured I'd use a placeholder bucket name and rename it later.**

Skip the placeholder. A bucket's name must be globally unique, and neither its name nor its location can be changed afterward.

For Enterprise Frontier Safeguards (EFS, beta) on Claude models on Google Cloud (Google managed), turn on three services in each project that will hold a bucket or key:

```bash
gcloud services enable \
  storage.googleapis.com cloudkms.googleapis.com iam.googleapis.com \
  --project=BUCKET_PROJECT_ID
```

If your encryption key is in a different project from your buckets, run the command for that project too.